A `github_repository` resource in Claude Managed Agents (beta) clones a GitHub repo into the session container while the session initializes, before the agent runs. Repositories mounted this way are cached. The practical effect shows up later: future sessions that use the same repository start faster. An application that creates many sessions against one codebase benefits from this caching.